The current Claude lineup consists of four models, priced here per million tokens as base input / output:

- Claude Fable 5.2: $8 / $40
- Claude Opus 5.6: $4 / $20
- Claude Sonnet 5.6: $2 / $10
- Claude Haiku 5.5: from $0.10 / $0.50

Each of the four has a 1M-token context window and a 128K-token max output on the synchronous Messages API, matching the legacy Claude Opus 5.5.